In Anthropic's Go SDK, the name `BetaToolRunner` marks the route to tool use with Claude. As the `Beta` prefix signals, this tool use support is a beta feature. It sits alongside the SDK's support for the Claude API itself, so a Go codebase gets both ordinary API calls and beta tool use from one library. `BetaToolRunner` should not be mistaken for the Agent SDK, which is not yet available for Go.